**Origin of the two-breakpoint layout for a multi-turn agent**

One cache breakpoint on the system prompt and one on the most recent message: that was the entire prompt caching configuration applied to the public tau2-bench retail harness, which otherwise sends the whole conversation uncached each turn. With it, Claude Sonnet 5 at default effort went from $0.223 USD to $0.062 USD per task in Anthropic's September 2026 test. The layout came out of the Claude API skill's `cost-optimize` command.